A theater's lighting-cue annotator is written in an in-house scripting language that has an HTTP client but no Anthropic SDK. Its maintainer still wants to call the Claude API without keeping a static key around.

Workload Identity Federation remains usable. The SDK normally runs the exchange and refresh loop, but the token exchange underneath is an HTTP request you can make yourself, either for a language without SDK support or for debugging. It posts the identity provider's JWT to `POST /v1/oauth/token` with the RFC 7523 `jwt-bearer` grant, passing the federation rule ID, service account ID, and organization ID, plus the workspace ID when the rule covers more than one workspace.

The response follows RFC 6749 §5.1 and delivers a short-lived `sk-ant-oat01-...` token. Without the SDK, the annotator has to repeat the exchange itself before that token expires.